**Querying, counting and aggregating contracts in Claude**

For working across contracts, a Claude marketplace plugin offers tools named for querying (`signeasy_query_contracts`), counting (`signeasy_count_contracts`) and aggregating (`signeasy_aggregate_contracts`). For a closer look, it lists `signeasy_get_contract_details` and `signeasy_get_contract_field_values`, and a further tool, `signeasy_get_repository_filters`, is named for repository filters. The plugin that includes all six, under the tagline "Track contract status, activity, and signers", is Signeasy.